RE_CONNECTING (`4000`) is the first of the connection errors in the Zoom plugin's error-code reference for the Zoom Meeting SDK for Web, and the advice is to wait for reconnection. DISCONNECT (`4001`) means the user was disconnected and should check the network and try rejoining. INVALID_PARAMETER (`4003`) flags an invalid join parameter, so all required fields need checking. PARTICIPANT_EXIST (`4008`) says the user is already a participant. SERVER_ERROR (`4009`) is an internal server error, handled by retrying the request. The plugin is a Claude plugin for Zoom integrations.